Nothing in the error logs explains why a podcast show-notes generator occasionally returns no reasoning and misses its cache. The affected runs share one trait: a configuration reload altered the reasoning option while a transcript search was still in progress.

A change to the `thinking` setting between a tool call and its tool result raises no error on the Claude API. The API serves that request with thinking off, and it can strip thinking blocks that would otherwise leave the turn invalid. Cached messages miss as a result of the change as well.

To fix the generator, read the `thinking` value once when the turn starts and reuse it for every request of the tool loop, applying the reloaded value only after Claude's full response. Since no error marks the problem, checking the response for `thinking` blocks shows whether Claude thought.